Marta maintains a transcription service that listens in on her language school's Zoom classes. At the campus with a congested network, the service gives up before it ever manages to connect.

The RTMS bot example in the `rtms` skill of the Zoom plugin, a partner-built Claude plugin in anthropics/knowledge-work-plugins, covers this case. RTMS (Real-Time Media Streams) bots read meeting media over WebSockets, and two settings govern the initial connection. `connection_max_attempts` defaults to 5; the example says to raise it on slow or congested networks and to lower it when fast failure detection is needed. `connection_retry_delay_ms` defaults to 5000 (5s); raise it for high network latency, and lower it on a local, low-latency network.

Marta's congested campus calls for more attempts. The example's `loadConfig()` reads these values from `RTMS_CONNECTION_MAX_ATTEMPTS` and `RTMS_CONNECTION_RETRY_DELAY_MS`, so she can set them per deployment.